**External Storage and data controls in the Anthropic C# SDK (13.13.0 and 13.14.0)**

External Storage was added to the Admin API beta in version 13.13.0 (2026-11-23) of the Anthropic C# SDK, together with webhook events for external storage failure and recovery. Version 13.14.0 followed on 2026-11-24. It added Google-managed data controls for Google Cloud projects and for user profiles, as well as support for compliance review cases, notices and items.